**Can I treat webhooks as the definitive record of whether Claude can use our encryption key? No event means all good?**

Silence doesn't prove that. On the Claude API, an organization with organization webhooks, which are in beta, can get an event after someone disables a customer-managed encryption key (CMEK) or removes Anthropic's access to it, and another event when the key works again. Some cases send no event, though, so an encryption key event might not arrive. Errors give you a second signal: while a key is disabled, Messages API requests in a workspace that uses it return a 400 error with the code `cmek_key_disabled`.